**Q: With the Zoom Video SDK on Linux I can pull raw frames out of a session, but it's read-only, isn't it? No way to push my own audio or video in?**

It works in both directions. The `video-sdk/linux` skill of the Zoom plugin, in Anthropic's knowledge-work-plugins repository, lists two separate capabilities. Raw data access captures raw audio and video frames, with video as YUV420 and audio as PCM. Raw data injection sends custom audio or video into sessions. Screen sharing offers a similar choice: the Zoom Video SDK for Linux can share screens or inject custom share sources.